**Q: A colleague told me the valuation pages of the earnings-reviewer plugin's report include a chart showing how the price target moved. True?**

Your colleague is right. In the earnings-analysis skill of the earnings-reviewer plugin, published in Anthropic's financial-services repository, pages 8-10 of the earnings update report cover Valuation & Estimates and embed 1-2 charts. Chart 10 is the one described to you: a price target walk that runs from the old target to the new one. The other chart listed for those pages is Chart 9, which shows valuation bands for either P/E or EV/EBITDA.